Directing a team's pooled Claude API credits into a Claude Console organization calls for one person with two roles: Admin or Billing in the Console organization, and Primary Owner or Owner on the plan. That person selects the organization in the **API credits** section, where linking doubles as accepting the program terms. For Claude Team plans, the section sits on claude.ai under **Organization settings > Billing**.